**Review questions: Kostiantyn Vlasenko of Respiro**

These questions cover answers that Kostiantyn Vlasenko, creator of the stress management iOS app Respiro, gave to the Claude Code Day Zero Questionnaire, a set of questions for founders in Anthropic's profile of him dated May 1, 2026.

**What title did Vlasenko propose for a book about his startup journey?**
He answered "Autonomous by Design".

**Which two people did he name as inspirations?**
He named LeBron James and Warren Buffett.

**What did he credit each of them with?**
For James, he pointed to discipline, consistency and a long-term mindset. He called Buffett's field very different but saw "the same core traits" there: patience, consistency and clarity of thinking over decades.

**What kind of achievement did he say he admires?**
Vlasenko said he admires people whose greatness comes from staying consistent for a very long time rather than from luck.

**Which setup did he use for most of his work?**
By his estimate, about 70% of his working time was spent on a MacBook hooked up to an external monitor, a keyboard and a mouse.

**How was the rest of his time split?**
Around 20% was on just his laptop, when he was not at home. About 10% was from his phone.

**Why did he work from his phone?**
It usually happened when he got an idea and didn't want to wait.